**Sharing Claude Code rules with everyone in a repository**

To make a Claude Code permission rule or hook reach every person working in a repo, commit it in the repo's `.claude/settings.json`. Expect different timing for different entries. A teammate who opens the project is covered by the committed deny rules immediately, yet the `allow` rules do nothing for them until they have accepted the trust dialog for that folder. When the committed hooks start running on their computer is likewise decided by workspace trust. If a shared allow rule seems ignored for one colleague, check whether that dialog was accepted.